Browsing last month's runs, a developer at a comic-book marketplace finds his listing agent's conversations still there. He had assumed that an agent with no stored secret would leave nothing stored at all.

The agent uses workload authorization grants, a beta feature of Claude Managed Agents available by request, to call an MCP server under its own identity. That removes the secret, but sessions remain stateful resources, and their transcripts persist until he deletes them. The feature isn't eligible for zero data retention (ZDR), with one exception: self-hosted Managed Agents under Legacy ZDR. It isn't eligible for HIPAA either, a status that applies to all Managed Agents sub-features. These terms cover the `/v1/agents`, `/v1/sessions` and `/v1/environments` endpoints.

To clear the old conversations, he has to delete them himself.